**What does one of these "progress update" things look like in raw JSON? I'm a beginner and can't find a field for it.**

There is no special field on the tool call. On supported models such as Claude Fable 5.1, a progress update (a beta Claude API feature) is a standalone `thinking` block with a signature of its own. Here is one introducing a `read_file` call:

```json
{
  "type": "thinking",
  "thinking": "Tokens in auth.py last an hour. Checking whether session.py refreshes them.",
  "signature": "Es8CCkYICxIM..."
},
{
  "type": "tool_use",
  "id": "toolu_01A09q90qw90lq917835lq9",
  "name": "read_file",
  "input": { "path": "session.py" }
}
```

The text is empty under the default `display: "omitted"`; `display: "updates"` with the `thinking-display-updates-2026-08-18` beta returns it. Updates don't depend on interleaved thinking: they appear with it or without it, and one response may contain both.